**I have a scheduled task in Claude that uses Gmail, and at some point I clicked "Allow for all scheduled runs." Now it never asks. How do I take that back?**

That selection lets later runs use the tool without asking, which explains what you're seeing. To undo it, open the scheduled task, set it to **Manual**, and remove any approval listed under **Always allowed**.

Every scheduled task in Claude has its own approval mode, so repeat this check for any other task that uses the Gmail connector. **Manual** is the mode to select when you want to approve each email change yourself. When Claude next asks, **Allow once** approves just that change.